A project tag key's list has a ceiling on how many active values it can hold. When the list is full, the remedy is to archive values in claude.ai's settings first and add the new one afterward. Until then, the Claude Admin API's Add Project Tag Value endpoint, which eligible Claude Enterprise organizations use in beta, refuses the addition with status 400 and the error code `too_many_listed_tag_values`.